**Q: We already maintain an MCP Registry entry. If we also publish a Server Card, are we going to be translating between two completely different vocabularies?**

Mostly not, where the two overlap. SEP-2127, the Final Model Context Protocol proposal for MCP Server Cards (created 2026-01-21), has Server Cards and the MCP Registry's `server.json` use compatible metadata and field names where practical. That applies to concepts both formats cover, such as server identity, documentation and remote endpoints.

The two formats serve different consumers, so they are not one shared schema. A Server Card is a static document about a remote MCP server, while `server.json` describes registry entries. Reusing names for shared concepts cuts down on needless translation, and each owner can still evolve its own schema independently. Note the qualifier "where practical": expect compatibility on shared concepts, not identical documents.